# Troubleshooting: the streaming tool runner's loop throws, and the error is not an APIError

**Applies to:** the beta tool runner in the Claude TypeScript SDK (`client.beta.messages.toolRunner` with `stream: true`), using `betaZodTool` tools with eager input streaming, the setting that streams tool input as it is generated.

**Symptom.** `for await (const messageStream of runner)` rejects partway through a turn, and `err instanceof Anthropic.APIError` is false.

**Causes.** There are two usual ones. The connection may have dropped mid-stream. Alternatively, Claude's tool input was JSON that the SDK could not parse at all. The SDK parses a tool's input when its content block closes. Parsed input that breaks the Zod schema never reaches `run()`, whereas unparseable JSON rejects the whole iteration.

**Fix.** Catch the error, let real API errors propagate, and re-issue the turn for the others.

```typescript
// runner was declared with: let runner = client.beta.messages.toolRunner({ ..., stream: true })
for (let attempt = 0; ; attempt++) {
  try {
    for await (const messageStream of runner) {
      for await (const event of messageStream) {
        // handle events
      }
      await messageStream.finalMessage();
      attempt = 0;
    }
    break;
  } catch (err) {
    if (err instanceof Anthropic.APIError || attempt >= 2) throw err;
    runner = client.beta.messages.toolRunner({ ...runner.params });
  }
}
```

**Why a new runner is built.** A runner that has been consumed cannot be looped over a second time. Its `params` property carries the conversation up to the failure, and the failed turn was never appended to it. The replacement therefore picks up at the failed turn and does not repeat tool calls that already finished.

**Why the counter resets.** The limit is meant for failures in a row. Setting `attempt = 0` after each successful `finalMessage()` keeps scattered failures across a long run from adding up, while `attempt >= 2` still ends a turn that keeps failing.